The box-office assistant at a regional theater has two years of agents and conversation history on hosted Claude Managed Agents. Its developer is hunting for a way to pull all of that into the theater's new server. No such path exists: a self-hosted Claude Managed Agents server has its own database and starts empty, and neither resources nor past sessions can be imported from the hosted service.

The migration therefore has three steps. First, create the agents, skills, vault credentials, and memory stores again on the new server. Second, replace the old IDs in the client with the new ones. Third, check the results in the console on the server, because resources on a self-hosted server don't appear in the Claude Console.